Halfway through a long orchestral score, a sheet-music transcription agent pauses because it has spent its allowance. The developer's first idea is to lift the limit altogether, let the job finish, and put the limit back afterward. The last step is impossible on Claude Managed Agents (beta). A session that has a budget can have its cap changed or removed, but once the cap is removed, no new one can be set on that session.

Changing the cap to a higher amount keeps the session bounded. The amount, `max_list_cost.amount`, is a whole number of US cents in a string, so moving from `"500"` to `"900"` raises it from $5 to $9. Removal suits only a session that may run uncapped from then on. A related rule applies at the start: a session created without a budget cannot have one added.